**Keeping workflow instructions out of every Claude Code session**

Suppose a project has long instructions for running database migrations or reviewing pull requests, and most sessions touch neither. To avoid paying for those tokens each time, put the instructions somewhere that loads only when needed. In Claude Code that place is a skill, since skills enter context only upon invocation. The CLAUDE.md file behaves differently: it is read in at session start no matter what the task is. The recommended size for CLAUDE.md is under 200 lines of essentials.